`networking` is a key inside the `config` of a Claude Managed Agents cloud environment, that is, one with `'type' => 'cloud'`. It can be given `'type' => 'limited'` along with two boolean flags, `allow_package_managers` and `allow_mcp_servers`. Both flags sit inside the `networking` array next to its `type`, not at the top level of `config`. In PHP the array is passed to `$client->beta->environments->create`.

```php
$config = [
    'type' => 'cloud',
    'networking' => ['type' => 'limited', 'allow_package_managers' => true, 'allow_mcp_servers' => true],
];
```